**I treat `session.outcome_evaluation_ended` as "all evaluation is complete." Correct? Also, what fires if someone renames a session?**

Your reading is too broad. Among Claude Managed Agents webhooks (beta), `session.outcome_evaluation_ended` reports that outcome evaluation completed for a single iteration. It describes that one iteration, so don't take it as a statement about the session's whole evaluation.

A rename triggers `session.updated`, which covers changes to session properties such as the name or the configuration. Since webhook events carry only a `type` and an `id`, fetch the session with a `GET` request to read the current values.